**UI components that an agent or CI can verify at runtime**

So that an agent or a CI system can check components while an app runs, one Code with Claude workshop builds a Vite + React app whose components emit a machine-readable DOM contract. That app is the last of three phases in an AI-assisted product workflow, after an interview turned into a spec and four divergent design explorations done as static HTML. Anthropic's workshop is called "How We Claude Code" and sits in `how-we-claude-code/` of `anthropics/cwc-workshops`.